**Worked example: deleting a finished chat in Claude for iOS**

Priya has a Claude Pro plan, one of Anthropic's consumer products. She uses Claude for iOS, which she installed from the App Store listing "Claude by Anthropic." The Android app, Claude for Android, carries that same name on Google Play.

She has just finished a conversation about a dinner menu and no longer needs it. Because the conversation is still open on her screen, she can delete it from there:

1. She taps the "⋯" button in the top right corner.
2. She taps "Delete."
3. She confirms.

When Priya looks at her conversation history, the dinner chat is already missing, since a deleted conversation is removed from the history immediately. Removal from Anthropic's back-end systems follows a different clock: the conversation is deleted there within 30 days.

Priya also keeps a project for planning a garden, and she wonders whether deleting a chat has touched it. It hasn't. Deleting a conversation leaves the other data associated with her account in place. Her projects and her account information are kept until she deletes them herself or deletes her account. If she later decides that the garden project should go, she has to delete that project as its own step, because removing conversations will not do it for her.